An analyst named Dele pulls long lists of Zoom data for a university's events office. His old script fetched results page by page without trouble. After he switched it to a different way of querying Zoom, he kept the same paging logic, and now he is unsure how to ask for the next batch.

Dele has hit a known mix-up. The Zoom plugin for Claude, in its `graphql-queries.md` example under the `rest-api` skill, lists among the pitfalls seen in forum threads "Confusing GraphQL "cursor" pagination with REST `next_page_token`." Pagination is the splitting of a long result into pages. Zoom's REST API handles it with `next_page_token`, while GraphQL uses cursor pagination, and the two should not be confused. His GraphQL code needs paging built around the cursor rather than carried over from the REST version.